**Verifying a fix before switching delivery back on**

During a migration of her university lab's tracing server, Ingrid turned off the Anthropic destination that pointed at it. The server is up again. Her plan was to turn the destination on, see whether anything arrived, and turn it off quickly if nothing did.

She can skip that toggling. The Claude API lets a disabled telemetry destination be tested just like an enabled one, through the same endpoint:

```
POST /v1/organizations/telemetry_destinations/{destination_id}/test
```

The call sends one span named `anthropic.test` with the destination's registered headers and reports `success` or `failure` in `result.type`. Testing does not change the destination's `state`, so it stays disabled afterwards. Ingrid can run the test, read `result.error` if it fails, repair the server, and test again after waiting 10 seconds.